The `download` method of `client.beta.files`, in Anthropic's Python SDK, accepts a file's ID and returns that file's content. The returned object has a `write_to_file(out_path)` method that stores the content on local disk. With files listed for a Claude Managed Agents (beta) session, build `out_path` from `f.id`. The entry's `f.filename` is untrusted and must never serve as a path.

```python
file_content = client.beta.files.download(f.id)
out_path = os.path.join(out_dir, f.id)
file_content.write_to_file(out_path)
```

Here `f` is one listed file entry and `out_dir` is an existing local folder.